**We run Sonnet and Mythos in production. Which versions can use server-side fallback?**

Two of each: `claude-sonnet-5-5` and `claude-sonnet-5-6` for Sonnet, `claude-mythos-5-1` and `claude-mythos-5-2` for Mythos. Server-side fallback has the API retry a refused request on another model in the same call, and it supports ten models across four families:

- **Fable:** `claude-fable-5`, `claude-fable-5-1`, `claude-fable-5-2`
- **Mythos:** `claude-mythos-5-1`, `claude-mythos-5-2`
- **Opus:** `claude-opus-5`, `claude-opus-5-5`, `claude-opus-5-6`
- **Sonnet:** `claude-sonnet-5-5`, `claude-sonnet-5-6`

Check the exact version your services send against this list. The feature is in beta on the Claude API and on Claude Models on Google Cloud (Anthropic managed), with the beta header `server-side-fallback-2026-07-01`.